An entry in the `evals` array of `evals.json`, the eval definition file of the skill-creator plugin in Anthropic's anthropics/claude-plugins-official repository, has five fields. `id` is a unique integer, `prompt` is the task to execute, and `expected_output` is a human-readable description of success. `files` is an optional list of input file paths relative to the skill root, and `expectations` is a list of verifiable statements.

```json
{
  "id": 1,
  "prompt": "User's example prompt",
  "expected_output": "Description of expected result",
  "files": ["evals/files/sample1.pdf"],
  "expectations": [
    "The output includes X",
    "The skill used script Y"
  ]
}
```